**Short-run and long-run cost of bounding context**

No output tokens and only the changed suffix to re-process: that is the price of dropping a batch of old screenshots at once. Condensing the history on the server costs more per event, since the whole conversation is sent in an extra API turn, a multi-paragraph summary is generated, and the brand-new prefix leaves the cache cold. Over many later turns the balance may reverse, as user/assistant messages keep building up when only images are removed. The computer-use-best-practices README in Anthropic's claude-quickstarts repository draws this comparison between an interval-prune rollover and server-side summarization.